**Critical-path removals in Claude Code**

The critical-path removal check is a built-in Claude Code security feature. With the permission mode set to `default`, an `rm` or `rmdir` command that Claude Code recognizes as removing the working directory or another critical path needs approval. A matching allow rule doesn't skip that approval. There is an exception under the sandbox's auto-allow mode, where some critical-path removals in inline scripts run without it.